`tools`, `skills` and `mcp_servers` are top-level arrays on an agent in Claude Managed Agents (beta), and each has a maximum size. `tools` takes 256 entries, `skills` takes 500 and `mcp_servers` takes 20. The last array has an extra rule: every MCP server in it needs a `name` that no other entry uses.

```json
"mcp_servers": [
  {
    "type": "url",
    "name": "github",
    "url": "https://api.githubcopilot.com/mcp/"
  }
]
```

With this entry in place, a second server on the same agent cannot also be called `github`.